**Fallbacks, cheap turns and upgrades add a check**

Three routing patterns put more than one model on a single Claude API conversation: falling back when the primary model is down, handing simple turns to a less expensive model, and moving up from the starting model. In each of them, the `thinking` blocks sent back with the history face more than the prefix check, which looks for changes to earlier conversation content. A second preserved-thinking test applies as well, in the same response, and it is called the model check.